**Checking each member's limit against spend so far**

Comparing what a member has spent so far in the period with the limit in effect for that member takes one listing in the Claude API. The response covers each member of the organization and gives both the effective spend limit and the period-to-date spend. Anthropic's beta Organization reference names this call List Effective Spend Limits.

```
GET /v1/organizations/spend_limits/effective
```